**Q: I thought Claude Managed Agents queued messages no matter what, but my `user.message` came back as a 400. What's going on?**

Queuing is the normal behavior, but it has two exceptions, and you should check why the session stopped.

With `stop_reason: requires_action`, the session is waiting on your client and accepts only settle events. A `user.message` sent then returns a 400, unless the session has async tools. Resolve the pending call first: `user.tool_confirmation` for a call whose `evaluated_permission` is `ask`, or `user.custom_tool_result` for a custom tool's call.

With `budget_reached`, the session is paused at its budget and likewise accepts only settle events. To resume it, change the budget or remove it.